`EventType` callbacks are what a Flutter app handles after it has joined a Zoom Video SDK session, in the lifecycle recommended by the Zoom plugin, a partner-built Claude plugin in Anthropic's knowledge-work-plugins GitHub repository. Following `joinSession(joinConfig)`, the app uses the audio, video, share and chat helpers and then handles these callbacks. The workflow's event-handling step covers participant/session events and quality telemetry.